**Avoiding lost turns when tightening a Linux SSH host**

Running turns in Claude Desktop SSH remote sessions can vanish within two minutes of one administrative change on a Linux host. Any remote server whose time without a Claude Desktop connection already exceeds the new value shuts down, ending the Claude Code engines under it. Warning users beforehand and testing on a host free of other people's work are the precautions to take before setting or reducing the no-connection time limit.